`routines`, `models` and `rowAccessPolicies` are three BigQuery REST resources listed together in the bigquery-api skill's reference (anthropics/claude-tag-plugins). Routines are UDFs (user-defined functions) and stored procedures, models are BQML models, and `rowAccessPolicies` returns row-level security policies. With `{p}`, `{d}`, `{t}`, `{r}` and `{m}` for project, dataset, table, routine and model, the calls are:

```
GET/POST          /projects/{p}/datasets/{d}/routines
GET/PUT/DELETE    /projects/{p}/datasets/{d}/routines/{r}
GET               /projects/{p}/datasets/{d}/models
GET/PATCH/DELETE  /projects/{p}/datasets/{d}/models/{m}
GET               /projects/{p}/datasets/{d}/tables/{t}/rowAccessPolicies
```